A developer relations lead has three teams building plugins. Before a launch, he wants to know which requests to get listed publicly were filed, edited or withdrawn, without reading through every team's chat channel.

Such a request is a plugin directory submission: a request to list a plugin in the public plugin directory. The Claude Compliance API's activity feed, `GET /v1/compliance/activities`, records submissions on the API platform under three activity types. `platform_plugin_directory_submission_created` marks a new submission, `platform_plugin_directory_submission_updated` marks a change to one, and `platform_plugin_directory_submission_deleted` marks its deletion. The `activity_types[]` filter takes an array, so one request covers all three:

```http
GET /v1/compliance/activities?activity_types[]=platform_plugin_directory_submission_created&activity_types[]=platform_plugin_directory_submission_updated&activity_types[]=platform_plugin_directory_submission_deleted
```

A request that uses `activity_types[]` cannot also use `exclude_activity_types[]`.